Every Monday, the head of partnerships at an events company prepares a written summary and a few visuals about the state of her deals. Her team stores its customer data in Day AI, an AI-Native CRM, and she wants to know whether connecting it to Claude offers anything for presenting that data.

The Day AI Connector's listing in the Claude marketplace includes four tools for pages, views and charts. Two concern pages: `create_page` and `update_page`. The other two are `create_view` and `create_chart`. Pages are the only one of the three with both a create tool and an update tool in the list, while views and charts each appear with a create tool. For her weekly routine, the page tools correspond to the written summary and `create_chart` to the visuals.